**Running Claude Code with neither CLAUDE.md nor AGENTS.md**

Under `--safe-mode`, under `CLAUDE_CODE_DISABLE_CLAUDE_MDS`, or under `--bare` when `--add-dir` is absent, the Claude Code engine loads no instruction files. `AGENTS.md` does not slip in as a replacement in those situations; it is left out just as `CLAUDE.md` is. The built-in plugin that normally reads `AGENTS.md`, called agents-md, turns up nothing in its search and therefore contributes nothing.